**Code review: a team checklist for Claude Code ultrareview**

A teammate proposed these steps for running ultrareview, Claude Code's cloud review, on feature branches that are cut from `develop` in a repository whose default branch is `main`:

```text
1. Run /code-review ultra
2. On "Could not find merge-base", always run: git fetch --unshallow origin
3. On any other refusal, run step 2 and retry
```

**Step 1.** With no base branch given, Claude Code compares against the repository's default branch, `main` here. Our real base is `develop`, so write `/code-review ultra develop`. The merge-base error itself suggests passing the base explicitly when none was passed.

**Step 2.** Please remove "always". The error means that the branch and the base share no commit, and it has two fixes: pass the real base with `/code-review ultra <branch>`, or run `git fetch --unshallow origin` and rerun when the clone might not have full history. On a complete clone the unshallow command fails with `fatal: --unshallow on a complete repository does not make sense`. The habit may come from Claude Code versions before v2.1.221, whose hint suggested that command for every fetched base branch. Add one more case: when the base you passed was already in the clone, the hint asks you to make sure that the branch exists locally or on origin and to try `git fetch origin <branch>`.

**Step 3.** Other refusals have their own fixes. For `Your checkout has no branches (detached HEAD only)`, create a branch at the current commit with `git checkout -b <name>` and rerun the review.